Two teams at a game studio each run their own trace collector. The live-operations team and the tools team both want spans from the same Claude workspace, and Mateo, the administrator, wonders whether one team must forward copies to the other.

No forwarding is needed with telemetry destinations, part of the Claude API's beta organization endpoints. A destination is made of four things: an OTLP/HTTP endpoint, the request headers sent with every delivery to it, a setting for what the exported spans contain, and the set of workspaces it covers. It belongs to the organization, not to a single workspace.

A workspace's spans go to every enabled destination that covers that workspace. Mateo calls `POST /v1/organizations/telemetry_destinations` twice, once per collector, and covers the shared workspace both times. While both destinations stay enabled, both collectors receive its spans.